Someone who has an idea for an app, a tool or a game but does not program can still produce one and share it by explaining the idea to Claude in a conversation. Coding is not required at any point in that process, which is why Anthropic says the capability makes anyone an app creator. What Claude produces this way is called an artifact.